While testing a frame recorder built on the Zoom Video SDK for Windows, a QA engineer sees the output file stop growing. He wants the console log to tell him when the flow of frames begins and when it ends.

The raw data pipe delegate, the object that subscribes to a user's uncompressed video, has a callback for this. `onRawDataStatusChanged` reports a `RawDataStatus` value. The `RawVideoCapture` example in the partner-built Zoom plugin, in Anthropic's knowledge-work-plugins repository, treats `RawData_On` as raw data started and any other status as raw data stopped. It prints a line for each case, which gives him the log entries that he wants.

```cpp
void RawVideoCapture::onRawDataStatusChanged(RawDataStatus status) {
    if (status == RawData_On) {
        std::cout << "Raw data started" << std::endl;
    } else {
        std::cout << "Raw data stopped" << std::endl;
    }
}
```